Because competitor tiering and all later comparisons rest on an accurate picture of the drug being studied, that picture should be drawn from sources and never filled in from memory. It includes the company, target, mechanism, key clinical data, any stated development timeline, and the stage reached in the relevant indication and region. An unidentifiable drug halts the work: Claude asks the user, or, if the run is unattended, explains why under `iteration_notes` in `progress.json` and ends it. These instructions open the enumeration phase of asset-comps, a skill in Anthropic's anthropics/life-sciences GitHub repository.